# Code review: managed settings for Claude Code in a HIPAA-ready organization

The change adds Anthropic's recommended starting point to `managed-settings.json`, the administrator-deployed settings file for Claude Code, ahead of the HIPAA configuration (the Claude Enterprise setting for organizations with a Business Associate Agreement):

```json
{
  "forceLoginMethod": "claudeai",
  "forceLoginOrgUUID": "xxxxxxxx-xxxx-xxxx-xxxx-xxxxxxxxxxxx",
  "allowedProviders": ["anthropic"],
  "cleanupPeriodDays": 30
}
```

**Blocking: the UUID is still a placeholder.** Replace it with our organization ID. With a value that doesn't match, Claude Code exits at startup for every developer who signs in with a claude.ai account.

**Timing.** These keys direct developers to sign in with a Claude Enterprise account, block cloud providers and gateways, and set how many days each computer keeps local session data. They apply whether or not the HIPAA configuration is in effect, so they start working on deployment. Ask developers to back up local work first.

**Scope.** The four keys are a sample. We are responsible for deciding what our environment needs and for confirming that the configuration meets it. Please compare against `settings-hipaa.json` and `README-hipaa.md` at github.com/anthropics/claude-code/tree/main/examples/settings. That fuller example adds sandboxing, a network allowlist, and credential protections alongside local data retention.

**Gap: cloud sessions.** Settings deployed to computers don't reach Claude Code cloud sessions, which are available under the unified HIPAA configuration and not the earlier one. If developers will run them, an Owner needs to set the policy in server-managed settings and include the keys from this file.